When TSP information is read or changed for a whole Zoom account rather than for one user, the OAuth scopes use the short resource name `tsp` and always end in `:admin` or `:master`. That is how the Zoom plugin's granular scopes reference in anthropics/knowledge-work-plugins lists them: `tsp:read:tsp:admin` and `tsp:read:tsp:master` for reading, `tsp:update:tsp:admin` and `tsp:update:tsp:master` for changing. The matching Zoom endpoints are "Get account's TSP information" and "Update an account's TSP information".